**`Its location is on a network drive, has "." or ".." in its path, or couldn't be checked`**

This reason follows `is added but ignored` when Claude Code rejects a plugin marketplace because of where it sits. The same sentence can begin with `The folder or file it was added from`, which refers to the local path used to add it. Either path can fail by being on a network drive, containing a `.` or `..` segment, or being uncheckable. A marketplace added from a folder or file must be re-added from a copy on this computer, unless you trust a network-drive folder through `extraKnownMarketplaces` in user or managed settings.